Leaving a Zoom Video SDK session is the point at which the Zoom plugin's Windows screen share example releases every remaining share subscription. Each share still marked as subscribed has its canvas detached from the share window with `unSubscribeWithView`, and afterwards the `activeSubscriptions_` vector is cleared. `ScreenShareManager` connects this to the delegate callback in one line, which calls `CleanupAllShares()`:

```cpp
void onSessionLeave() override { CleanupAllShares(); }
```